**PKCE against an intercepted Zoom authorization code**

PKCE (Proof Key for Code Exchange) stops a stolen authorization code from yielding tokens, as the Zoom plugin's PKCE guide in Anthropic's knowledge-work-plugins repository explains. When an attacker who has intercepted the code tries to exchange it, Zoom asks for the `code_verifier`, the random secret generated by the app. The attacker does not have the original verifier, so the token exchange fails. The legitimate app then exchanges the code with the correct verifier and gets the tokens.